Three projects sit on a freelance designer's desk for the same client: a landing page, a sign-up flow and a settings screen. He needs all three to use the client's components, and he would like to adjust details himself where he sees them on screen.

Anthropic's June 17, 2026 beta update to Claude Design addresses both needs. Since that update, Claude Design keeps to a user's design system, the shared set of components a team designs with, across projects. His three projects can therefore follow the same system. The update also lets users edit directly on the canvas, the surface where the design appears, so he can make his adjustments there.

Anthropic named a third change alongside these two: Claude Design now connects to more of the tools that its users already use.